The general counsel of a toy company has just approved a letter to an online copycat, and her assistant wants a list of what remains before and after mailing. Once a cease-and-desist draft is approved, the cease-desist skill in Anthropic's ip-legal plugin (claude-for-legal repository) tells Claude to write a post-send checklist to `<matter-folder>/cease-desist/<slug>/checklist.md`. It covers:

- final read by the approver
- all `[VERIFY]` flags resolved
- all `[CITE]` placeholders filled and verified
- privilege markings stripped from the outgoing letter
- approver signed
- delivery method executed
- proof of delivery retained
- compliance deadline calendared
- an escalation plan if there is no response
- the matter created in `matters/` if not already

The approver is the person named for cease-and-desist letters in the approval matrix of the plugin's practice profile.